"How leading retailers are turning AI pilots into enterprise-wide transformation", Anthropic's article on AI in retail, describes what it calls a "familiar squeeze" on retailers. The squeeze has three parts. Margins are thin, customer expectations keep rising, and the pressure to automate, in the article's words, "runs headlong into the need to preserve service quality."